**Sharing Claude Code plugins across teams**

To get a plugin, meaning a packaged set of skills, hooks, subagents, and MCP servers, into the hands of other teams, you distribute it through a catalog that names each plugin and says where to fetch it. A person adds the catalog to Claude Code once. After that, a plugin's name is what they use to install it. This catalog is a plugin marketplace.